**Worked examples in the Zoom plugin's REST API skill: what's there?**

Five complete examples come with `build-zoom-rest-api-app`, the REST API skill in the partner-built Zoom plugin in anthropics/knowledge-work-plugins:

- **Meeting Lifecycle** follows the Create → Update → Start → End → Delete flow with webhook events.
- **User Management** shows user CRUD (create, read, update, delete), listing with pagination, and bulk operations.
- **Recording Pipeline** downloads recordings by using webhooks together with the API.
- **Webhook Server** is an Express.js server with CRC validation and signature verification.
- **GraphQL Queries** covers queries, mutations and cursor pagination.

All five files sit in the skill's `examples/` folder, for instance `examples/meeting-lifecycle.md` and `examples/webhook-server.md`.